**Q: We moved to an organization-wide Claude key. I plan to attach the workspace header to every call we make, admin calls included. Any problem?**

Half of that plan is required and the other half will fail. A Developer API key scoped to the organization works in several workspaces, so each Claude API request made with it must say which one to use, through the `anthropic-workspace-id` header. Admin API requests are the exception. The Admin API, used for managing the organization, refuses that header, so leave it off those calls. If your code has a shared layer that adds headers, apply `anthropic-workspace-id` to Claude API requests only.